**Q: I picked a voice the first time I tried talking to Claude and now I'm tired of it. Am I stuck with it?**

You can change it. Claude's voice mode offers several voices, and each language has its own set.

On the web or Claude Desktop, open Settings > Capabilities and scroll to Voice settings; if Voice doesn't appear there, look under Settings > General. Clicking a voice plays a preview, and a second click stops it.

In the mobile app, start voice mode and tap the gear at the top right. On iPhone, some chats show the gear at the bottom left instead. From there you can set both the voice and its speed.